`onSessionJoin`, `onUserVideoStatusChanged` and `onUserLeave` are the three Zoom Video SDK callbacks that make up the video subscription flow in the Zoom plugin's Windows Canvas API example, from Anthropic's `knowledge-work-plugins` repository. Each has one job. In `onSessionJoin` the application subscribes to self video, meaning the local user's own video. In `onUserVideoStatusChanged` it subscribes to a remote user's video, and only when that video is on. In `onUserLeave` it unsubscribes and cleans up. The Canvas API lets the SDK render the subscribed video directly to a window.